**Claude Science app work copied to another account**

A member who also uses a second Claude organization or account may add their employer's Claude Science app work there, and the resulting copy is governed by that destination's settings. Admins planning the move from the standalone app should know that their setting for adding app work doesn't prevent this. Turning off **Allow members to add previous Claude Science app work** keeps work out of their own organization, but it has no effect on additions made elsewhere.